**Briefing: token reporting for server-side fallback in the Claude beta Messages API**

*Background.* Server-side fallback is an opt-in retry on one or more substitute models when the requested model declines for policy reasons. Its token usage appears in `usage.iterations`, an array of type `BetaIterationsUsage` that breaks usage down by sampling iteration. Every entry carries its own input and output counts and cache statistics and is discriminated by `type`. Four entry kinds exist: `BetaMessageIterationUsage`, `BetaCompactionIterationUsage`, `BetaAdvisorMessageIterationUsage` (for an advisor sub-inference iteration) and `BetaFallbackMessageIterationUsage`.

*The fallback entry.* `BetaFallbackMessageIterationUsage` holds the token usage for the fallback-model attempt. It is the terminal entry of a turn that a fallback model served. A hop is one step in the fallback chain, and when a fallback hop's output is the message returned, the iteration that completed it is reported with the fallback type in place of `message`.

*What stays ordinary.* Two kinds of iteration in a fallback request still produce `message` entries: a hop that declined, and the earlier tool-loop iterations of the hop that served the response. These are `BetaMessageIterationUsage` objects with `type: "message"`. Each one lists `input_tokens` and `output_tokens`, plus `cache_creation_input_tokens` and `cache_read_input_tokens`, both with a default of 0. The `cache_creation` field splits cached tokens by TTL or is null, and `model` is a Model or null.

*The signal to check.* Whether a fallback model served the response is indicated by the presence of a `BetaFallbackMessageIterationUsage` entry in `usage.iterations`.